After a presentation is copied, renamed, or placed in another folder, its earlier conversation with Claude is offered to the user, who selects Continue to reopen it. The original file behaves differently: its most recent conversation reopens when the pane opens, with a notice, and New chat is the control for starting over. Both behaviors belong to the Claude pane of Claude for PowerPoint, Anthropic's PowerPoint add-in.